**Couldn't archives have stayed as just another option for MCP skills? More ways to download seems harmless.**

A second way to serve the same skill is a compatibility hazard, and that was one of the two reasons archives were removed from SEP-2640, the Model Context Protocol (MCP) Skills Extension created on 2026-04-23. The other reason was the security risk of unpacking.

Archives were a second encoding of content that the protocol could already express as individual resources. To be certain of reading any skill, a host would have needed to support both forms. A skill offered only as an archive would have been unreadable to a host that implemented individual-file reads alone. With a single retrieval form, any conforming host can read any conforming skill, which the SEP calls keeping the compatibility floor flat.